Nonstandard schema keywords are only partly honored by Claude API structured outputs: some of them go unenforced, and string lengths are not enforced either. A schema can state such a rule without the API holding the output to it, so the application must test those values after the response arrives. Both structured outputs features share the gap. It applies to JSON outputs, where `output_config.format` sets the shape of Claude's response, and to the inputs of tools marked `strict: true` under strict tool use.